After pasting a snippet for live replies into a recipe-suggestion service, a Java developer sees the compiler reject four class names it cannot resolve. She tries guessing a single package for all of them and gets nowhere.

The streaming classes of the Claude Java SDK are spread across three packages:

```java
import com.anthropic.core.http.StreamResponse;
import com.anthropic.helpers.MessageAccumulator;
import com.anthropic.models.messages.Message;
import com.anthropic.models.messages.RawMessageStreamEvent;
```

`StreamResponse`, from `com.anthropic.core.http`, is what `client.messages().createStreaming(params)` returns. Its type parameter is `RawMessageStreamEvent`, the type of each streamed event, found in `com.anthropic.models.messages`. `MessageAccumulator` lives in `com.anthropic.helpers` and builds the final message from those events. `Message`, also in `com.anthropic.models.messages`, is the type that `accumulator.message()` gives back once the stream has been read to its end. Adding these four lines resolves those four names in the recipe service.